Working at practice level with no matter attached is recorded in the litigation-legal plugin by giving the `Active matter:` line the value `none — practice-level context only`. That line sits in the practice-level CLAUDE.md file. Moving onto a particular matter changes the same line. In Anthropic's claude-for-legal repository, the first change comes from `/litigation-legal:matter-workspace none` and the second from `/litigation-legal:matter-workspace switch <slug>`, where the slug identifies the matter.